**Q: I'm looking at the Claude API's analytics endpoints and can't tell `summaries` from `users`. When would I use each one?**

They differ in both scope and time span. Get Activity Summaries, at `GET /v1/organizations/analytics/summaries`, returns activity summaries for the organization as a whole, and it covers a date range. List User Activity, at `GET /v1/organizations/analytics/users`, breaks activity out per user, but for one given day, and its results use cursor-based pagination.

So an organization-wide picture across a stretch of dates comes from `summaries`. A view of what each individual user did on a particular day comes from `users`, paged through with a cursor. Both are GET endpoints in the Claude API beta reference under `/v1/organizations/analytics/`.